A team lead's onboarding guide tells new hires to pull the current MCP inspection tool from the `main` branch of its repository. A colleague mentions a rewrite, and he wonders whether those instructions will keep pointing at the same code.

They will need a change. The charter of the Inspector V2 Working Group, a Model Context Protocol community group, plans that by the end of Q2 the existing Inspector on `main` in `modelcontextprotocol/inspector` is moved to the `v1.x` branch and officially deprecated. `v1.x` is described as a maintenance branch. The migration is owned by the working group leads and is listed at the planning stage. If his team wants to stay on the older tool after the move, the guide should name `v1.x`. The replacement Web, CLI and TUI Inspectors are targeted for general availability by the same end-of-Q2 deadline.